Does your configuration name a region in the host, following the pattern `{region}-aiplatform.googleapis.com`? Then it uses Claude Models on Google Cloud (Google managed), whose other hosts are `aiplatform.eu.rep.googleapis.com`, `aiplatform.us.rep.googleapis.com` and `aiplatform.googleapis.com`. That offering, operated by Google within Agent Platform, is the one with a choice of regional, multi-region or global endpoints. By contrast, `global` is the location for Claude Models on Google Cloud (Anthropic managed).